Hugo, a bioinformatician, keeps a browser tab open for weeks because he is afraid of losing one important Claude conversation among many others. A simpler approach exists on claude.ai: a conversation can be renamed and then pinned in the Claude sidebar, which makes it easy to find again. This suits any chat that will be reused over a long stretch. Claude Academy's AI Fluency for Scientists (beta) course uses exactly this step, asking learners to rename one conversation "AI Fluency course chat" and pin it, since they return to it for most of the course. If Hugo is unsure how to pin it, he can ask Claude.